The "Support" option in the Claude for Government admin portal is where contact with Anthropic Support begins. It sits at the bottom of the portal, and clicking it is the first step in the prioritized support path for Claude for Government. That path is open to Claude for Government Desktop Org Admins and Tenant Admins only; people who hold any other role cannot use it.